# Design note: a live activity feed for a Claude Sonnet 5.6 agent

**Goal.** Users watch a tool-using agent work, reading the progress updates that the model writes between tool calls.

**Constraint.** Claude Sonnet 5.6 sends any update longer than a sentence or two inside a `thinking` block, and those blocks have a signature but no text by default. A feed built for Claude Sonnet 5, Sonnet 4.6, Sonnet 4.5, Sonnet 4, Haiku 5.5 or Haiku 4.5 found updates in `text` blocks and would lose the longer ones. A feed built on Claude Sonnet 5.5 with `between_tools` thinking stops showing updates too.

**Request choice.** The feed needs progress and has no use for reasoning, so it sets `display` to `"updates"` in the Messages API thinking configuration:

```json
{ "type": "adaptive", "display": "updates" }
```

This value returns just a summary of each update. It is a beta option, so requests carry the `thinking-display-updates-2026-08-18` header. The alternative, `"summarized"`, adds reasoning summaries. Ruby SDK code spells the field `display_`, while C# and Go use `Display`. The prompt can also ask the model for progress updates.

**Rendering.** The feed walks the content in arrival order, showing every `text` block and every `thinking` block that has content.

**History.** What the feed skips still belongs in the conversation. The tool-use loop returns each `thinking` block exactly as received, empty blocks included, so storage keeps the full response content separately from the displayed view.